Two complaints reach Hannah, a backend lead at a travel booking firm, every week. New endpoints get merged without integration tests, and nobody wants review comments on files that a tool generated.

Both fit in a `REVIEW.md` file at the repository root, which Code Review for Claude Code reads when reviewing GitHub pull requests. The file can encode company or team style guidelines, language- or framework-specific conventions that linters don't cover, things to always flag, and things to skip. Hannah writes:

```markdown
Always flag: any new API route must have an integration test.
Skip: don't comment on generated code.
```

These rules sit on top of the default correctness checks, which don't cover missing test coverage or formatting preferences. Code Review is available on Team and Enterprise plans, except for organizations with zero data retention enabled.